**Final steps of "Your own server certificate" on Docker Compose**

"Your own server certificate" ends with three actions for a Claude Enterprise MCP tunnel, taken after you've issued the certificate and its CA is on the tunnel. First, check the server certificate and go on only if the check passes. Second, delete the `setup` service from `docker-compose.yaml`. Third, give the proxy its certificate and key by copying them into `data/` from the deployment directory:

```bash
sudo install -m 0600 -o 65532 -g 65532 /path/to/tls.crt /path/to/tls.key data/
```